**A tie between two candidate causes is a result**

Evidence in a quality investigation can back two possible root causes to the same degree. Claude is told to show both candidates in that case instead of choosing one. The tie counts as a genuine finding, and it comes with the test that would decide between the two causes. The rule is one of the edge cases in `inspection-to-capa`, a skill in the Claude for Manufacturing plugin from Anthropic.